**Vision (images) on Claude Platform**

Vision is the Claude Platform feature that lets Claude read and analyze images that a developer sends to it. It is one of the platform features that work across Claude's APIs. An application could, for example, send a photograph of a handwritten shopping list and ask Claude what the list says, or send a picture and ask for an analysis of its contents.